A data analyst gets a prompt asking whether Claude may search a folder called `../archive-2019`, outside her project. She has no memory of that folder and starts hunting for it, assuming the prompt proves it's there.

It may not exist at all. For calls to its Glob tool (find files by name) and Grep tool (search file contents), Claude Code settles the permission question first and only afterward looks at whether the directory or path is real. When the `path` falls outside the session's working directories, the read-permission check runs even if nothing exists at that location. So the prompt tells her only that Claude asked to search there. She can approve or decline based on whether she's comfortable with the read, without treating the prompt as evidence about her disk.